**Q: I heard "MCP Grouping Convention v0.1" is part of the MCP spec now. Should my server implement it to stay compliant?**

It is not part of the spec, and it is not meant to be one. MCP Grouping Convention v0.1 is an item on the work agenda of the Model Context Protocol (MCP) Progressive Disclosure Working Group, with the status Proposed and its champion still to be determined. As described, it would be a documented pattern for grouping MCP primitives (Tools, Resources, Prompts and Tasks), explicitly not a spec. The group can document patterns but cannot require specific client or server behavior, so your server has no obligation to follow it.